# Welcome note for a new teammate: how our Ruby code configures Claude API tracing

Hi, and welcome aboard. Before you edit our integration, here is how we use the OpenTelemetry options of the Anthropic Ruby SDK. OpenTelemetry records operations as spans, and a tracer provider is the object those spans come from.

One startup rule comes first. We register the provider in an `OpenTelemetry::SDK.configure do |config| ... end` block, and that block has to execute ahead of the first SDK call we want traced. Please keep new traced calls after it.

You will find two clients in the app, and they coexist in the same process:

```ruby
client = Anthropic::Client.new(open_telemetry: {tracer_provider: OpenTelemetry.tracer_provider, traces: {content_mode: :content}})
quiet_client = Anthropic::Client.new(open_telemetry: false)
```

Pick `client` for work you want to see in traces. Pick `quiet_client` when tracing should be off, which is what passing `false` as `open_telemetry:` does.

Count the braces in the first line when you change it. `tracer_provider:` sits directly in the `open_telemetry:` hash. `content_mode:` is one level deeper, because it belongs to the hash under `traces:`.

You will also meet `open_telemetry` in a second place. We attach a conversation ID to an individual request, and it goes under `request_options:`:

```ruby
message = client.messages.create(
  model: "claude-opus-5-6",
  max_tokens: 1024,
  messages: [{role: "user", content: "Hello, Claude"}],
  request_options: {open_telemetry: {conversation_id: "conv_42"}}
)
```

The path to that value reads `request_options:`, then `open_telemetry:`, then `conversation_id:`. Since it is supplied with the call, the one `client` object can send different conversation IDs on different requests.